**Q: At work an admin had to switch on write access before Claude could send email. Who switches it on for my personal Outlook.com account?**

Nobody has to. For personal Microsoft accounts, Claude's Microsoft 365 connector has no admin setting for write tools, which are the tools that take actions such as sending mail. They become available as soon as you connect the account, and you give the consent yourself. Personal accounts can be connected on Free, Pro, Max, and Ultra plans.

Having no admin step doesn't remove the safeguards on these tools. Attribution, rate limits, and the attachment restriction still apply to write tools on a personal account. The Teams tools aren't included for personal accounts at all.